Jonas, who maintains a payments service, fixed his Claude Code setup to an Opus model ID supplied by his gateway team. Requests pass through the company's LLM gateway (a proxy in front of Google Cloud's Agent Platform) and get answers, but he can no longer adjust the effort level or use extended thinking.

This can happen when a pinned model ID is one the installed Claude Code version doesn't recognize. Features such as effort levels or extended thinking can then stay disabled on that model.

The fix is to declare what the model supports. Since Jonas pinned the ID with `ANTHROPIC_DEFAULT_OPUS_MODEL`, he lists its capabilities in `ANTHROPIC_DEFAULT_OPUS_MODEL_SUPPORTED_CAPABILITIES`. That variable has Sonnet and Haiku counterparts, which serve the same purpose for unrecognized IDs pinned in `ANTHROPIC_DEFAULT_SONNET_MODEL` or `ANTHROPIC_DEFAULT_HAIKU_MODEL`.